**External guests and progressive authorization**

Some meeting participants are not Zoom users at all, and others use Zoom but have not installed a particular Zoom App. Both groups count as external guests, and they arrive in the app unauthenticated. An app needs a way to ask them for authorization step by step from that starting point. According to the `zoom-apps-sdk` skill of the Zoom plugin, found in Anthropic's `knowledge-work-plugins` repository, the mechanism for making these progressive requests is called guest mode.